Two startups discover that each has built an optional add-on for the Model Context Protocol (MCP) under nearly the same name. The platform lead at one of them considers tacking on a random suffix so that the names never clash.

MCP extension identifiers already have a convention for this. An identifier has the format `{vendor-prefix}/{extension-name}`, and SEP-2133, created on 2025-01-21, says that the vendor prefix SHOULD be a reversed domain name that the extension author owns or controls. The purpose is to prevent identifier collisions, and the approach resembles Java package naming conventions.

A company that owns `example.com` would use `com.example/` as its prefix, giving an identifier such as `com.example/websocket-transport`. The platform lead should reverse her own company's domain in the same way. Because SEP-2133 is preserved as a historical record, the current MCP specification remains the authority.